"Display Summary" is the last action of Step 2 (Protocol Foundation) in the clinical-trial-protocol skill from the anthropics/healthcare repository. It tells Claude to show a concise report with the intervention name, protocol version and date, the Step 2 completion status, the title page plus completed Sections 1-6, the size of the foundation file and a DRAFT disclaimer. The report ends with next steps: review the protocol foundation, then continue to Step 3 for intervention details, which are Sections 7-8.